**Add > Upload plugin for a pilot on a Claude Team plan**

**Add > Upload plugin**, on your plugins page at https://claude.ai/customize/plugins/yours, uploads a plugin to your own account, and that is how a pilot begins on a Claude Team plan, which has no group setting. **User-created skills** or **Members can create plugins** must be on. After the upload, share the plugin with specific people. When the pilot is done, add the plugin for the organization and set its availability.